**Building an MCP server marketplace. How often should it sync from the MCP Registry?**

Regularly but infrequently. A marketplace counts as a downstream aggregator, meaning a service that consumes the MCP Registry's server metadata, and aggregators are expected to pull new metadata through the MCP Registry API on that kind of schedule. Once per hour is the example cadence; it illustrates the expectation and isn't stated as a fixed requirement.

Keep in mind that the MCP Registry is in preview, so breaking changes or data resets may happen before general availability. The MCP Registry Aggregators guide has more information for your case.